Tax season peaks, and a document-summarizing tool finds that a loyal accounting firm's Claude organization is refusing charges. The founder would rather absorb a day's usage than leave the firm stuck.

Claude Platform OAuth linked billing (beta) allows that. Send the refused request again as one that you pay for, setting `bill_to: "self"` in `billing_policy`. A request that sends `billing_policy` needs the beta header `user-profiles-billing-2026-10-01`.

The credential matters. Send the request as your app's operator service account, not with the customer's access token, so a code path that normally uses the firm's token has to switch credentials for this fallback.

Check one thing before promising it to the firm. An organization that Anthropic has limited to billing customers can't pay for requests itself, so the option isn't available to it.